**Manual assembly of `partial_json`: two use cases**

Manual assembly means that application code itself concatenates the `partial_json` fragments of a Claude tool-use stream and parses them when the block closes. It fits when the SDK in use provides no accumulator helper, and it fits when a developer wants full control over how the input is put together. In any other situation the SDK's accumulator helper does this work. The choice is the same for standard streaming and for fine-grained tool streaming with `eager_input_streaming`, since both follow one accumulation contract.